When a single self-hosted Claude Managed Agents (beta) worker both claims sessions and executes their tool calls itself, the sessions use the same working directory. No separate sandbox is launched for each one. This arrangement is the in-process pattern, and it is what the `ant` CLI worker in the self-hosted sandboxes quickstart uses.